**Claude for PowerPoint gets nothing back from our LLM gateway. Preflight passes. Why?**

Check the CORS (cross-origin resource sharing) headers on the actual responses. The taskpane of the Claude Office add-ins (Claude for M365) loads from `https://pivot.claude.ai`, which makes every request to your organization's gateway cross-origin. The browser silently discards any response that lacks CORS headers, so the gateway can answer correctly while the add-in never sees the reply.

Setting the header only on the OPTIONS preflight is insufficient. The gateway must return it on every response: GET, POST, OPTIONS, and all error responses.

```
Access-Control-Allow-Origin: https://pivot.claude.ai
```

The value `*` is also accepted for this header.